The **Request higher limits** button, at the top right of `platform.claude.com/spending/rate-limits`, opens a form for asking for higher limits or a higher usage tier on Claude Platform on AWS. It requires the Claude Console Admin role, and an organization can send one request every 24 hours. Anthropic support reviews the request and replies to the contact email entered. Organizations with HIPAA readiness enabled, a Zero Data Retention (ZDR) arrangement, or customer-managed encryption keys (CMEK) turned on can't use the form.